Two spellings of a Claude API request lead to the same thinking mode on Opus 5 and later and on Sonnet 5 and later. One passes `thinking: {type: "adaptive"}`. The other has no `thinking` parameter at all, as in this Python SDK call to Claude Opus 5.6. Both get the default mode of these models, adaptive thinking.

```python
with client.messages.stream(
    model="claude-opus-5-6",
    max_tokens=64000,
    messages=[{"role": "user", "content": "Solve this logic puzzle"}]
) as stream:
    for text in stream.text_stream:
        print(text, end="", flush=True)
```